`[0, {n_lines}]` is the valid range for `insert_line`, the field that tells the `insert` command of the Claude API memory tool which line the new text follows. `{n_lines}` stands for the number of lines in the file, and `0` means the beginning. When a value falls outside that range, the application code that runs memory commands is advised to return:

```text
Error: Invalid `insert_line` parameter: {insert_line}. It should be within the range of lines of the file: [0, {n_lines}]
```

Fill in the rejected value and the file's line count.